**What's the overall recipe for getting JSON out of an image with the Claude API? Just the steps.**

There are three. First, write a custom tool whose `input_schema` lists the fields you want back. Second, send one request that carries the image, a text prompt asking for the data, and that tool in `tools`. Third, when Claude answers with a `tool_use` content block, take that block's `input`: it is the JSON object holding the extracted values.

The tool's schema acts as the shape of your output, so the data you need is already in the call Claude makes. The Claude Cookbook's "Using vision with tools" recipe follows exactly this pattern in Python, defining a `print_nutrition_info` tool and printing its `input` after Claude reads a nutrition label image.